# Code review: a shell script that prints a service account's workspace role

The script under review calls the Claude API endpoint Get Service Account Workspace Member and prints one field with `jq`.

```bash
export ANTHROPIC_API_KEY="$ADMIN_API_KEY"

curl https://api.anthropic.com/v1/organizations/workspaces/$WORKSPACE_ID/service_accounts/$SERVICE_ACCOUNT_ID \
    -H 'anthropic-version: 2026-10-21' \
    -H "Authorization: Bearer $ANTHROPIC_API_KEY" \
  | jq -r '.workspace_role'
```

**Blocking: the credential is the wrong kind.** The URL, the `anthropic-version: 2026-10-21` header and the `Authorization: Bearer` form are all correct. The first line, however, loads an Admin API key into the bearer value, and this endpoint does not accept Admin API keys. The variable must hold an OAuth access token with the `org:admin` scope.

**Blocking: the status code is never checked.** The script pipes whatever comes back into `jq` as if it were a membership record. Two cases break that assumption. The endpoint returns 400 when the workspace is archived, and it returns 404 when the service account is archived. Capture the HTTP status, parse the body only on 200, and report 400 and 404 separately.

**Approved: the field choice.** A 200 response is a `ServiceAccountWorkspaceMember` object, the record of the service account's membership. Its `workspace_role` field holds the role in the requested workspace, so it is the right field for this script. One value it can print is `workspace_admin`.

**Suggestion: print more of the record.** A sample 200 body also contains `created_by_actor_id`, `service_account_id`, `workspace_id`, the boolean `implicit` (`true` in that sample) and `type`, set to `"service_account_workspace_member"`. Printing the two IDs beside the role shows which pair the answer belongs to.